# Pre-update audit: three general changes in Claude Desktop v19.28495.1

The General changes in Claude Desktop v19.28495.1 (2026-12-15) also covered 19.28495.0, which some computers received first. Each one tests an assumption that an organization's infrastructure may have been relying on. Ask the owner of each system one question.

**For the proxy or gateway owner: are the trusted certificates marked as certificate authorities?**
This change was labeled breaking. Sessions started refusing trusted root and intermediate certificates that lack the certificate authority marking or are restricted to a different use. Test connection is no evidence here, because it passes while every message fails. The order of the fix is to install a reissued certificate, and then take out the old copy.

**For the owner of the IP allowlist: does it hold both address families?**
Sessions switched to Happy Eyeballs (RFC 8305), in which IPv6 and IPv4 addresses are attempted in turn. IPv6 is usually tried first. An organization with an IP allowlist needs its IPv6 ranges entered alongside its IPv4 ranges.

**For the author of each local MCP server: does the code enforce its own defaults?**
Earlier, when Claude left out an optional argument, Claude Desktop added the default value, and those additions could clear fields or archive records. The release ended that practice. Consider a cleanup tool that lists a dry run as its default but never applies that default when the argument is absent. After the update, a call without the argument carries out the real cleanup. The server has to treat the missing argument as a dry run itself.